The OpenAI Agents SDK migration recipe, number 04 in the Claude Agent SDK cookbook within anthropics/claude-cookbooks, lists two key concepts beyond the primitive mapping and the port itself. The first is a choice between two interfaces of the Claude Agent SDK: `ClaudeSDKClient`, which is stateful, and `query()`, which is stateless. The recipe explains when to use each. The second is observability, specifically how to wire the SDK's OpenTelemetry export into an existing stack.